**Customer-paid Claude usage and Priority Tier capacity**

A company that builds a product on the Messages API may want its customers to cover the Claude usage they generate there, each paying via a Claude organization of their own. The feature that arranges this is linked billing. Separately, an organization with Priority Tier capacity can allow a request to draw on that capacity, which Claude Platform supports through service tiers.